A developer on an internal tools team wants to give a test install of an Office add-in a blank slate. She edits its ID and display name, loads it again, and is puzzled to see the old conversations still there.

Claude for M365 follows the ordinary web rule for storage. Office reads the manifest, the file that describes the add-in, finds the `<SourceLocation>` URL, and opens it in an embedded browser. That browser assigns storage by the page's address, meaning its scheme, host, and port. The add-in's ID, version, and display name never enter the lookup.

A manifest is therefore closer to a bookmark than to a container, and deleting a bookmark does not delete a site's cookies. Her renamed install still points at `https://pivot.claude.ai`, so it opens the same store. Only a different address produces a new, empty one.